"Technically public" internals are a category that the Anthropic C# SDK treats separately in its versioning. The phrase covers library members that application code can access but that are not intended or documented for external use. Such members can change in a backward-incompatible way in a minor release of the `Anthropic` NuGet package, as an exception to the SemVer conventions that the package generally follows. Public accessibility alone is thus no sign that a member will stay the same throughout a major version.